**How to Build Trust with an Agent on Your Team**

These steps follow the practices that Anthropic describes in "Building effective human-agent teams" (June 24, 2026).

1. **Experiment widely.** Give the agent many different tasks, much as you would take time to assess a new human colleague. This teaches you what the agent is capable of, how to describe a goal clearly, which skill files it needs and which prompts best elicit the behavior you want.

2. **Review by hand at first.** Manual review in the beginning lets you vet quality, provide feedback and design task verification checklists.

3. **Make the work checkable.** Anthropic reports that its best long-running agents have many ways to verify their work before a human looks at it. Code has tests, and most other work can be verified as well. Technical docs, for example, can have rubrics and style guides applied to them.

4. **Separate doing from checking.** It often helps to give one agent the task and a second agent the job of checking the first agent's work, an arrangement often called the "Doer-Verifier" agent harness. Tell the agent to use a "verifier" agent as part of the task.

5. **Build in reflection.** Ask agents to review their own misses so that the work improves over time.

6. **Expand scope by task type.** Track the kinds of tasks on which each agent has earned autonomy, and widen its scope for a task type after repeated successes.

7. **Retest as models change and improve.** Prompts may need re-wording, and guardrails that used to be helpful may constrain a smarter model from pursuing more creative solutions.